**Q: My SSH key has always worked, but after I updated Claude Code, sandboxed `git pull` gives `Permission denied (publickey)`. Did something change?**

Claude Code v2.1.341 and later hide most of the `~/.ssh` folder by default from commands that run in the Bash sandbox, the feature that restricts Claude's shell commands. Git can't use a key that it can't read.

Add your key file, plus `~/.ssh/config` if you have one, to the `sandbox.filesystem.allowRead` list in `~/.claude/settings.json`. The tradeoff is that any sandboxed command can then read that key, not just Git.

Next, look through your `sandbox.credentials` and `sandbox.filesystem.denyRead` entries and confirm that the key file is readable. If Git still fails once you've also checked the host, corporate proxy, and SSH agent, remove those `allowRead` entries.